A message saying that something can't be shown on your profile leaves two ways forward on Claude: replace the item with something different, or contact support if you believe it was flagged in error. The message relates to the checks Anthropic runs against its rules on a Claude profile's name, bio, links, photo, and collection names. The profile feature is in beta on Ultra plans.